**What `Webhooks.Unwrap` does with a request**

`client.Beta.Webhooks.Unwrap` combines two steps for a Claude Managed Agents webhook received by a Go server. It checks the signature using `ANTHROPIC_WEBHOOK_SIGNING_KEY`, and it parses the payload into an event. Its inputs are the raw request body and the request headers, `r.Header`, and it returns the event together with an error. The handler branches on `event.Data.Type` afterward. The method is part of the Anthropic Go SDK's beta namespace.

```go
event, err := client.Beta.Webhooks.Unwrap(rawBody, r.Header)
if err != nil {
    panic(err)
}
switch event.Data.Type {
// one case per webhook type the handler cares about
}
```